**`the watch was cancelled`**

`the watch was cancelled` is a reason that Claude Code gives in the `Stopped watching` line when a watch ends. A watch is Claude's ongoing work on a pull request after `/ship`'s review or `/steward`. This reason means that you pressed `Esc` or `Ctrl+C`, either at the prompt or while Claude was working, or that you stopped the task in `/tasks`. Before v2.1.331 the wording is `its check-in was cancelled`, where check-in is what Claude's messages call its work on the pull request. An `Esc` that closes the `/tasks` list leaves the watch running.